Before an existing commerce agent can be compared with the `anthropics/commerce-agents` reference, both codebases have to be located and the agent described with evidence. The presence of `shopping-agent/core/shopping_agent/backend.py` marks the current repo as the reference; without it, a clone is used. Lacking a user-supplied path, the agent is taken to be whatever code builds the model request. Each map row gets one line backed by a file and line, no comparing happens until Step 3, and the user sees the map in chat first. This is Step 1 of the commerce-builder plugin's `/review-commerce-agent` command.